The environment key and the session (worker) token are two of the credentials in the openshell-policy design for Claude Managed Agents. The environment key is held by the poller and the first lines of `on-work.sh`; it can claim any session queued to the worker environment and never reaches a sandbox. The session token goes to one sandbox's worker over stdin, and briefly to the dispatcher hook's `admit` step, which reads the session's agent with it. It grants that session's routes for a short time and never reaches files, arguments, environment variables or the stored sandbox definition.